**Questions and answers about custom widgets in Claude for iOS**

*Is this the same as the Claude widget that opens a new chat?*
No. The widget that starts a new chat, dictation, or a photo is a separate feature. A custom widget is one that Claude makes at your request and that you add to an iPhone or iPad Home Screen.

*Which plans include it?*
Pro, Max, and Ultra, where it is in beta.

*Do I have to describe a widget from scratch?*
No. Templates are in Settings > Widgets in the Claude app. A chat request such as "Make me a water tracker widget" works too, except in an incognito chat, where widgets can't be made.

*Does the model matter?*
Yes. The newest Opus or Sonnet model makes the best widgets.

*Can I send my widget to a friend?*
Sharing isn't possible in the app or on the web, and a copied link opens only for you. Your friend can ask Claude for a widget of their own.

*Can it appear outside the Home Screen?*
A small widget can also show in StandBy, in CarPlay, and on an iPad Lock Screen.

*How do I swap or resize one?*
Touch and hold the widget. Tap "Edit Widget" to choose another widget, or tap a size to resize it.

*Does it follow my text size setting?*
With a text size above the default, widget text grows where it has room. At accessibility text sizes, a large widget shows less content in larger text. If colors are hard to tell apart, ask Claude to add words or symbols.